**Q: What field names do hookify conditions use for shell commands and user prompts?**

Each event type in hookify, Anthropic's plugin for writing hooks as markdown rule files, exposes its own fields. For bash events, which trigger on Bash tool commands, the field is `command`, and it holds the bash command string. For prompt events, which trigger on user prompt submission, the field is `user_prompt`, and it holds the user's submitted prompt text. Stop events, which trigger when Claude wants to stop, use general matching on session state. The field name goes on the `field` line of a condition, next to an `operator` and a `pattern`, in the rule's YAML frontmatter.